**`--app-info` with `tools/list` (MCP Inspector CLI)**

`--app-info`, added to `--method tools/list` in the Model Context Protocol (MCP) Inspector CLI, produces output that shows which tools have a UI, known as an MCP App. A `jq` filter can select on the `hasApp` field and print `toolName`, giving the list of tools to smoke-test. In this command `$URL` is the address of an HTTP server:

```bash
mcp-inspector --cli "$URL" --transport http --method tools/list --app-info \
 | jq -r 'select(.hasApp) | .toolName'
```